**Cost of srt's Windows profile read grant**

The first run of the profile read grant in the Anthropic Sandbox Runtime (srt, Windows alpha) places an access entry on every file under the directories it grants, and on the excluded ones too. On a large profile this can take minutes, and no other session of the same user can start until it finishes. A later refresh does less work: it reads one access list for each recorded path and writes only what has changed.